# Textbook passage: the tool use system prompt across Claude Opus 4 to Claude Opus 4.8

A newer model version does not always have a smaller tool use overhead, and the Claude Opus 4 line shows this. The overhead in question is a special system prompt that the Claude API includes automatically when a request uses `tools`. It enables tool use, and its tokens are added to the normal input and output tokens in the request's total cost. Each model below has one count for a `tool_choice` of `auto` or `none` and a second for `any` or `tool`, assuming at least one tool is provided.

Claude Opus 4 and Claude Opus 4.1 require 313 tokens for `auto` or `none` and 315 for `any` or `tool`, as does Claude Sonnet 4. All three are retired, except on Claude Models on Google Cloud (Google managed). Claude Opus 4.1 also remains on Bedrock.

Claude Opus 4.5 uses 496 and 588 tokens. Those figures also apply to Claude Haiku 4.5 and to Claude Sonnet 4.5, which is retired except on Amazon Bedrock (bedrock-runtime). Claude Opus 4.6 is one token higher in each case, at 497 and 589, and Claude Sonnet 4.6 has the same pair.

The peak is Claude Opus 4.7. Its 675 tokens for `auto` or `none` and 804 for `any` or `tool` are the largest counts among all listed models. Claude Opus 4.8 drops to 290 and 410.

Consider 1,000 requests with tools and a `tool_choice` of `auto`. The system prompt totals 497,000 tokens on Claude Opus 4.6, 675,000 on Claude Opus 4.7, and 290,000 on Claude Opus 4.8.